Extended thinking, the legacy setting that pairs `thinking.type: "enabled"` with `budget_tokens`, has available status on three models in the Claude API's Messages API: Claude Mythos Preview, Claude Opus 4.5 and Claude Haiku 4.5. This Python SDK request uses it on Claude Haiku 4.5:

```python
client = anthropic.Anthropic()

response = client.messages.create(
    model="claude-haiku-4-5",
    max_tokens=16000,
    thinking={"type": "enabled", "budget_tokens": 10000},
    messages=[{"role": "user", "content": "What is 25% off $120?"}],
)
```